**`msg="cma-server listening"` and `"status":"ready"`**

`msg="cma-server listening"` in the server's log and `"status":"ready"` from the readiness endpoint are the two signs that a self-hosted Claude Managed Agents server is up after `docker compose up --build -d`. For a few seconds after start, the endpoint may answer `"status":"degraded"` while its first checks run. A `degraded` answer that persists, or `"status":"not_ready"`, calls for troubleshooting.

```bash
docker compose logs -f cma-server
curl -s http://127.0.0.1:8400/cma-server/readyz
```